Claude Haiku 5.5 belongs to the current Claude lineup, with pricing that starts from $0.10 for input and $0.50 for output per million tokens. It has a 1M-token context window, 128K max output on the synchronous Messages API, `medium` default effort on the Claude API, and a June 2026 knowledge cutoff. Its thinking mode is listed as "Adaptive", without the "always on" label.